A part-time administrator at a language school, Tomasz, is building a small internal form from which department heads can request their own section of the school's Claude organization. He wants to know which boxes must be filled in and which can stay blank.

His form would call Create Workspace, `POST /v1/organizations/workspaces`, in the Claude API's beta organization API. Only one body parameter is required: `name`, a string of 1 to 255 characters. The form should therefore refuse an empty name or one longer than 255 characters. The smallest valid body is:

```json
{"name": "Evening Courses"}
```

The other six body parameters are optional: `data_residency`, `display_color`, `external_key_id`, `inference_data_privacy`, `tags` and `user_profile_id`. Tomasz can put them in an advanced section or leave them out.